**Inbound and outbound: reading Anthropic's IP address lists**

Anthropic services use fixed IP addresses for connections in both directions, and those addresses don't change without notice. Some traffic falls outside the fixed lists and uses other addresses. The two directions are named from Anthropic's side of the wire, which is the opposite of how a customer's network team sees them.

*Outbound* addresses are the ones Anthropic connects from when it reaches your systems, for example when it makes a tool call to your MCP server. Your firewall sees that traffic as incoming. The outbound IPv4 ranges are:

```text
160.79.104.0/21
153.61.208.0/20
```

*Inbound* addresses are the ones your network connects to when it reaches the Claude API, Claude Console, or claude.ai, including Team and Enterprise plans. Your firewall sees that traffic as outgoing, and you should allow it if your network restricts outgoing connections. The inbound ranges are:

```text
IPv4: 160.79.104.0/23
IPv4: 153.61.224.0/22
IPv6: 2607:6bc0::/48
```

The two lists overlap: the inbound range `160.79.104.0/23` sits inside the outbound range `160.79.104.0/21`. That overlap is intended. It doesn't let one rule do both jobs, though, because a firewall rule written for one direction doesn't cover the other. A company that hosts an MCP server behind an allowlist and also limits what its own machines can connect to needs two sets of rules: one that accepts connections from the outbound ranges, and one that permits connections to the inbound ranges.